The Message Batches API is the Claude API's option for handling large volumes of Messages requests, meaning the requests that send messages to Claude. It processes them asynchronously and reduces their cost by 50 percent. The endpoint is:

```
POST /v1/messages/batches
```

It fits jobs made of many requests, such as summarizing a large archive of articles, where asynchronous processing is acceptable.